**Python: which type imports change when my async-tools loop moves to `client.beta.messages.create`?**

Four types change, and they come from a different module. A loop for async tools on the Claude Messages API (slow calls answered with `status: "running"`, final results sent later) uses this import in the Claude Python SDK:

```python
from anthropic.types import ContentBlock, MessageParam, ToolResultBlockParam, ToolUnionParam
```

With the beta call, replace it with:

```python
from anthropic.types.beta import BetaContentBlock, BetaMessageParam, BetaToolResultBlockParam, BetaToolUnionParam
```

Each name gains a `Beta` prefix, so update your annotations to match. These beta types support `status` and the wait tool. The switch is needed only when you add a beta feature such as server-side `fallbacks`, along with its header, because async tools alone don't require it.